# Worked example: reading the `agent` object of a Bedrock session thread

Get Session Thread (Amazon Bedrock), in the Claude API's beta Managed Agents interface, retrieves one execution thread of a session. Here is an excerpt of Anthropic's example response:

```json
{
  "id": "sthr_011CZkZVWa6oJjw1rgXZpnBt",
  "agent": {
    "id": "agent_011CZkYqphY8vELVzwCUpqiQ",
    "description": "A focused research subagent.",
    "mcp_servers": [],
    "model": {
      "id": "us.anthropic.claude-sonnet-5-5",
      "effort": {
        "type": "low"
      },
      "inference_geo": "inference_geo",
      "speed": "standard"
    },
    "name": "Researcher",
    "skills": [],
    "system": "You are a research subagent that gathers and summarises sources for the coordinating agent.",
    "tools": [
      {
        "configs": [],
        "default_config": {
          "enabled": true,
          "permission_policy": {
            "type": "always_ask"
          }
        },
        "type": "agent_toolset_20260401"
      }
    ],
    "type": "agent",
    "version": 1
  },
  "session_id": "sesn_011CZkZAtmR3yMPDzynEDxu7"
}
```

Start with the identifiers. Three resources appear, and in this example each has its own prefix: `sthr_` for the thread, `sesn_` for the session and `agent_` for the agent.

Next, the `agent` object has ten fields: `id`, `description`, `mcp_servers`, `model`, `name`, `skills`, `system`, `tools`, `type` and `version`. This agent is named Researcher, its `type` is `"agent"`, it is at version 1, and its `mcp_servers` and `skills` arrays are empty.

The `model` field is an object rather than a bare string. The model ID sits at `agent.model.id` and reads `us.anthropic.claude-sonnet-5-5`. Beside it, `effort` is a nested object, `{"type": "low"}`, `speed` is `"standard"`, and there is an `inference_geo` field.

Finally, `tools` is an array with one entry, a toolset of type `agent_toolset_20260401`. Its `configs` array is empty. Its `default_config` has `enabled` set to `true` and a `permission_policy` whose `type` is `always_ask`.